**Must I remove the entries in my agent's `skills` array before mounting a repo with its own skills? I'm worried Claude Managed Agents will choke on duplicate names.**

Leave them in place. Attached skills, which are listed in the agent's `skills` array, coexist with repository skills, which are discovered in the root `.claude/skills` directory of a repository mounted via `github_repository` on a cloud sandbox. A name clash doesn't remove either skill. If a repository skill shares its name with an attached skill, both are available, and each is announced to the agent with its own path. The same holds when two mounted repositories each contain a skill with the same name. Since neither copy replaces the other, a matching name is no way to override a skill.